**Building a stream accumulator for cited answers from the Claude API**

A streamed Messages API response with citations enabled arrives as a series of events. An accumulator turns those events back into the list of `text` blocks that a non-streamed response would hold in `content`.

Consider the order of events in a short example with one block. `message_start` comes first, and `content_block_start` opens the block at `index` 0. Two `content_block_delta` events follow, both with `index` 0: one has a `text_delta` and the next has a `citations_delta`. Then `content_block_stop` closes the block, and `message_stop` ends the message.

Citations have no event type of their own. They share `content_block_delta` with ordinary text, and only `delta.type` tells the two apart. This Python function receives each event's `data` already parsed into a dictionary and assumes that the response consists of text blocks:

```python
def accumulate(events):
    blocks = {}
    for event in events:
        if event["type"] == "content_block_start":
            blocks[event["index"]] = {"type": "text", "text": ""}
        elif event["type"] == "content_block_delta":
            block = blocks[event["index"]]
            delta = event["delta"]
            if delta["type"] == "text_delta":
                block["text"] += delta["text"]
            elif delta["type"] == "citations_delta":
                block.setdefault("citations", []).append(delta["citation"])
    return [blocks[i] for i in sorted(blocks)]
```

The key is the singular `citation`, because one delta holds one citation. `append` adds it to the current block's list and preserves any citations received earlier.

Using `setdefault` creates the list only when a citation arrives. The result mirrors the non-streamed shape, in which blocks that state a supported claim have `citations` and linking text such as ". The custom document mentions " lacks the key. Joining the `text` values in order gives the full answer.